Code that wants a struct from the Claude API, not free text, can use structured outputs in the Anthropic Rust SDK, which is in beta. Enable the `schemars` Cargo feature and give the struct the `serde::Deserialize` and `schemars::JsonSchema` derives. Sending the request through `parse()` with that struct as the type argument gets JSON in the struct's shape, already deserialized, from `reply.parsed_output?`.

```rust
#[derive(serde::Deserialize, schemars::JsonSchema)]
struct Order {
    product: String,
    price: f64,
}

let params = MessageCreateParams::builder()
    .model(Model::ClaudeOpus5_6)
    .max_tokens(1024)
    .messages([MessageParam::user("Extract the order: one notebook for $4.50")])
    .build();
let reply = client.messages().parse::<Order>(params).await?;
let order = reply.parsed_output?;
```